The Claude Code CLI Dev Container Feature from the GitHub repository anthropics/devcontainer-features has one listed requirement, Node.js. The dependency is automatic: when Node.js is not already present, the feature installs it. A devcontainer that lacks Node.js can therefore still add the feature, whose purpose is to install the Claude Code CLI.